**Test plan: negative cases for a Files API integration**

This plan covers a service that uploads documents to the Claude Files API and cites them by `file_id` in later requests. The Files API works with every model, through both the Messages API and Managed Agents. Each case names a fault to provoke or mock and the status code that the service must handle.

**Naming cases, all expecting 400.** A valid name is 1 to 255 characters long. Try an empty name and a 256-character name. Then try one name for each forbidden character: `<`, `>`, `:`, `"`, `|`, `?`, `*`, `\`, `/`, and a control character from Unicode 0–31, such as a tab. As a control, `q3-summary.pdf` breaks neither rule.

**Block cases.** Reference an image file from a `document` block and expect 400 for a type mismatch. Check the request builder too: Messages requests accept a `file_id` in `document`, `image` or `container_upload` blocks, whereas a Managed Agents `user.message` event accepts one in `image` or `document` blocks.

**Size cases.** A file above 500 MB should return 413. A 500 MB plain text file is within the upload limit, but a `/v1/messages` request that references it should return 400, since it exceeds the context window.

**Download case.** Requesting the content of a file that the service uploaded should return 400.

**Quota case.** Mock an organization at the 1 TB storage limit and expect 400.

**Lookup cases.** A `file_id` that doesn't exist should return 404, and so should one that the caller has no access to.

Five distinct faults in this plan share 400, so the mocks need a separate fixture for each one.